On Kubernetes, `server.config` holds the settings file of a self-hosted Claude Managed Agents server. It is a value of the server Helm chart, and you edit it in your Helm values file. Watch for text that resembles a number or a boolean, and put it in quotes, as in `"0123"`. Unquoted text of that kind can fail in two ways: Helm might alter the value without reporting any error, or the server might not start.